**Q: I review a lot of decks. Which slip-ups does the cookbook's brand guidelines skill warn about?**

The applying-brand-guidelines skill in Anthropic's claude-cookbooks repository lists seven common mistakes in its sample REFERENCE.md for the fictional Acme Corporation:

1. A generic blue is used instead of Acme Blue #0066CC.
2. The logo is stretched rather than kept at its aspect ratio.
3. Colors outside the approved palette appear.
4. Font families are mixed.
5. The logo is missing from the first page.
6. Dates use a format other than "Month DD, YYYY".
7. Decimal places are inconsistent, when currency should have 2 and percentages 1.